**Which beta header turns on adding or dropping tools between turns with Claude? An old blog post shows one I can't match to anything.**

Two headers are current: `inline-tools-2026-09-15` and `mid-conversation-tool-changes-2026-07-01`. Both go with `tool_addition` and `tool_removal` content blocks, placed on a `{"role": "system", ...}` message appended to `messages[]`. Earlier previews of mid-conversation tool changes used a different header and different block shapes, and both of those are deprecated, so don't copy either from older material.

The first header accepts tools by value or by reference. The second is by reference only, and it is the only one on Bedrock Mantle and Vertex. A removal in Python, which must sit immediately before an assistant message or last in `messages`:

```python
{"role": "system", "content": [
    {"type": "tool_removal", "tool": {"type": "tool_reference", "name": "get_weather"}},
]}
```

Claude Sonnet 5 is not supported.